**Q: My company uses a different AI assistant, not Claude. I figured that rules me out of AI Fluency for Builders, since it's an Anthropic course. Right?**

No, you can take it with the assistant you already have. The Claude Academy course AI Fluency for Builders recommends that learners have access to an AI tool for hands-on practice, and any AI assistant will work for that purpose. The examples shown in the lessons use Claude.ai, so what you see in the course may look different from your own tool, but Claude.ai itself is not required for the practice.